# Briefing: Setup and Conduct Rules in `cocounsel-legal:deep-research`

**What it is.** `cocounsel-legal:deep-research` is the Westlaw Deep Research skill of CoCounsel Legal, an external plugin in the GitHub repository anthropics/claude-for-legal. The skill file sits at `external_plugins/cocounsel-legal/skills/deep-research/SKILL.md`, and its header sets these values:

```
name: cocounsel-legal:deep-research
version: 0.1.0
allowed-tools:
  - mcp
  - Bash
```

**What it depends on.** A connected `cocounsel-legal` MCP server is the stated prerequisite. Claude is told to verify availability before starting research. With no connection, the skill's direction is to inform the user and stop there.

**What happens behind the scenes.** After the tool `legal_research_start_deep_research` returns, Claude is to save the `conversation_id` it received, an identifier needed for later calls, and pass it to check_deep_research_status. The first check should follow a wait of roughly 10 seconds, and the skill's reason is that the server is still setting up.

**What the user hears.** The skill's communication rules keep that machinery out of the conversation. Conversation IDs and status checks both appear on the list of things never to mention, alongside tool calls, tool-call budgets, polling, internal limits, `percent_complete`, and any other implementation detail. The instruction reads: "Always speak about the research itself, not the mechanics of how you are tracking it." If Claude has to pause for an internal reason before the research completes, it is told not to explain why. It should let the user know that research is ongoing and that a report will be completed soon.